A data analyst found a bug while using Anthropic's Computer Use Demo and fixed it on her own machine. Now she wants to know how to get that fix in front of the people who maintain the project.

The development process in the demo's CONTRIBUTING.md, part of the anthropics/claude-quickstarts repository, has three stages. She starts by forking the repository, which gives her a copy of her own, and creating a branch there for her changes. Next she makes the changes while following the project's coding standards, which include PEP 8 style and type hints for all Python functions. Finally she submits a pull request with a clear description of the changes.

For the analyst, that means moving her local fix onto a branch of her fork, checking it against the standards, and describing plainly what it changes. Bugfixes are always welcome under the project's contribution policy.